So that developers of other gateways can implement the same features as Anthropic's own control plane for Claude Code, Anthropic said on June 29, 2026 that it was publishing the underlying protocol. The protocol in question is the one used by the product introduced that day for Amazon Bedrock and Google Cloud, the Claude apps gateway.